**Catching an attack as it enters the context window**

Hostile instructions can reach a computer use agent as hidden page text, as commands placed inside an image, or as an interface element built to deceive. To catch these, Anthropic runs probes over content as it comes into Claude's context window. A suspected injection is flagged, and Claude's behavior is adjusted once an attack is identified. Anthropic's name for this layer of defense is real-time classifiers, as set out in its May 13, 2026 computer use best-practices article for Opus 4.6, Sonnet 4.6, Haiku 4.5 and Opus 4.7.